Vendor review is an agent idea in the Agent SDK workshop (anthropics/agent-sdk-workshop) that evaluates a vendor proposal against internal criteria. Of the ten ideas that work with the workshop's existing tool library, it is the one mapped to a single tool category, `knowledge`. Two sub-agents go with it: `verifier` and `classifier`.